A turn-scoped system message is the way to remind a quiet agent to send progress updates, the short notes that Claude writes between tool calls. Use it when the system prompt already says when you want updates and a turn still goes silent. Your app counts the tool-calling steps that passed without an update, then sends the message asking Claude for one. The display setting for the updates is a Messages API beta.